**`model_binding_mismatch` entries**

`model_binding_mismatch` entries appear in a Claude API response when a conversation moves to a model that cannot read an earlier thinking block. They come from the model check of preserved thinking, the mechanism on models such as Claude Fable 5.2 that records which conversation and model produced each block. These entries are expected, unbilled, not a 400 in any test to date, and not a bug in the app's harness. They still represent lost reasoning, so a report should state them. Count them apart from `prefix_binding_mismatch` entries, which are the metric for history edits.